Claude Opus 5.6 does not accept every Messages API request that earlier models accept. If the model ID is the only thing that changes, a request that succeeds on the current model can come back with a 400 error. Examples of settings that can cause this on Claude Opus 5.6 include a `tool_choice` type other than `auto` or `none`, the sampling parameters `temperature`, `top_p` and `top_k`, and a prefilled assistant turn at the end of `messages`.